The Amass Connector, a life sciences connector in the Claude marketplace, divides its data into six collections that it calls "Cores." They are BioMedCore, TrialCore, DrugCore, RegulatoryCore, GeneCore and PatentCore. In that order they hold publications and conference abstracts, clinical trials, drugs and molecules, FDA and EMA approvals, human genes, and life science patents. PatentCore is marked as Preview.